Someone whose medical records are spread across several providers, and who wants Claude to explain recent lab results, suggest questions for an upcoming appointment, or discuss which types of exercise suit them, needs a way to bring that history into the conversation. HealthEx provides it: this integration, built on Claude's support for remote connectors, securely gathers records from every care provider in one place. US users on the Pro, Max, or Ultra plan can connect it. Medical decisions still belong with a physician, since Claude does not diagnose or recommend treatment.